Ruth orders supplies for a community theater and wants Claude to stop needing her typed password for the lumber yard's site, while still checking with her before each sign-in.

The default permission mode for Claude's saved logins, "Ask every time," does this. (Saved logins are in beta and reaching Pro, Max, and Ultra plans in the US gradually.) Ruth approves every sign-in with her passkey, which she confirms by face, fingerprint, screen lock, or phone. The stored password is encrypted, and her passkey locks it. If she sets up a scheduled task that checks stock at the lumber yard, it needs her approval each time it has to sign in.

Losing the passkey has a cost: Ruth would have to type the lumber yard password in again. After a sign-in, Claude can also stay signed in without another prompt.